An author may want users on Claude Code v2.1.323 or later to receive an older plugin release when the newest one excludes their Claude Code version. If the marketplace entry fetches the plugin from a relative path or a `github`, `url`, or `git-subdir` source, Claude Code locates that release through git tags. Every release needs a `version` value in `plugin.json` and a pushed tag in the plugin's hosting repository. For a release that already shipped untagged, check out its commit and then run `claude plugin tag --push` from the plugin directory.